**Q: I already have models from other software. Can I bring them into Claude and keep working?**

Yes, in Claude 3D Builds (beta on Pro, Max, and Ultra plans), for certain formats. You can drag a STEP, STL, 3MF, or OBJ file onto a design that is already open. Alternatively, attach the file in a chat and say, "Open this in a 3D Builds artifact." The chat route accepts those four formats plus DXF and SVG. A STEP file can be as large as 400 MB, though large files are slow. Other computer-aided design (CAD) formats won't open, so export a STEP file from your CAD program first.